When an organization's Claude Code analytics dashboard stops receiving usage data from a group of developers, one cause to check is a telemetry opt-out in managed settings, the centrally deployed policy. The dashboard is fed by usage data that Claude Code sends, and turning telemetry off ends that sending for every developer covered by the policy. The entry to look for is `DISABLE_TELEMETRY` in the `env` block:

```json
{ "env": { "DISABLE_TELEMETRY": "1" } }
```